Some data is processed outside Google Cloud even when requests to Claude go through a Google Cloud project on the Anthropic-run offering. Supporting services do this, among them Anthropic's trust and safety systems. Retention follows the same policy as the Claude API, and that includes the requirements attached to particular models. The data processor is Anthropic, and the offering's full name is Claude Models on Google Cloud (Anthropic managed).